**Q: I'm new to using Zoom through Claude and keep running into errors with its MCP tools. Is there any troubleshooting reference for this?**

Yes. The Zoom plugin, a partner-built Claude plugin in the GitHub repository anthropics/knowledge-work-plugins, includes a skill called zoom-mcp, and that skill carries a guide titled "Common Errors — Zoom MCP Server". It lives at `partner-built/zoom-plugin/skills/zoom-mcp/troubleshooting/common-errors.md`.

The guide is a diagnostic reference for the most frequent problems with the Zoom MCP server. It sorts them into five groups: authentication issues, scope issues, search and retrieval issues, connection issues, and parameter and call-handling issues. Entries are headed by an error message or symptom, such as `Invalid access token` or a direct download returning `401`, followed by a cause, a fix or the required scope.